A wedding-planning app wants to unlock its "view vendor shortlist" button only when the research is truly over. The research is done by a Claude Managed Agents (beta) agent with dynamic workflows, so it may spread across workflow runs, which are jobs the agent starts for work with many pieces.

The app should require two things at once. One is a `session.status_idle` event whose `stop_reason` is `end_turn`. The other is that no run is open, meaning every `workflow_run.created` has been followed by its `workflow_run.status_ended`. A run paused by an interrupt still counts as open. In the Python SDK, with `open_runs` holding the IDs of the open runs:

```python
if event.type == "session.status_idle":
    done = not open_runs and event.stop_reason.type == "end_turn"
```

The first idle that passes both checks marks the work as done. The exception is an idle that the app's own request caused, such as an interrupt, which does not count.